Getting a plugin from its author's own catalog into Claude Code takes two steps, in a fixed order, both inside a session. These catalogs are third-party marketplaces and have no Anthropic review, so consult "Plugin security and trust" beforehand. Step one adds the repository:

```
/plugin marketplace add <owner>/<repo>
```

Step two installs the plugin, with the marketplace's name after the `@` sign:

```
/plugin install <plugin>@<marketplace-name>
```